**Blocking a self-hosted Claude Code session when organization settings can't be fetched**

*I don't want a session running if it couldn't download our org's policy from Anthropic. How do I make it refuse to start?*

Those are server-managed settings. For Claude Code self-hosted environments (public beta on Team and Enterprise plans), add this to the `managed-settings.json` in your runner image:

```json
{
  "forceRemoteSettingsRefresh": true
}
```

A session that fetches server-managed settings then won't start when the fetch fails. If Anthropic's API replies that your organization has no server-managed settings, that counts as a successful fetch.

Skip the key on runners that serve Claude Tag channel sessions, because those sessions fail to start with it set. Sessions that send model requests to Bedrock or Agent Platform don't fetch these settings, so the key doesn't stop them.